**Project and workspace inside the URL path**

Four values fill the URL when a Managed Agents session resource is fetched through Google Cloud: the project, the workspace ID, the session ID and the resource ID. The project follows `/projects/` and the workspace ID follows `/workspaces/`:

```
https://claude.googleapis.com/v1/projects/$ANTHROPIC_GOOGLE_CLOUD_PROJECT/locations/global/workspaces/$ANTHROPIC_GOOGLE_CLOUD_WORKSPACE_ID/invoke/v1/sessions/$SESSION_ID/resources/$RESOURCE_ID
```

This address belongs to the Claude API's beta Get Session Resource endpoint on Google Cloud (Anthropic managed).